**Claude Code on the web: warnings about unsaved work**

Claude Code on the web gained two safeguards in the 2.1.359 release of January 5, 2027. The first was a warning before you archive or delete a cloud session with files that aren't on GitHub. It applied only to some sessions started without a repository, on individual plans. The second was a notice, shown in some cloud sessions, when their unpushed work or files could soon be lost. That notice also says how to keep them.